Hour after hour, a property manager's agent works through maintenance requests in one session, and its growing history is the obvious place to save. Anthropic tested three context lifecycle levers on Claude Sonnet 5 on August 19, 2026, three runs per setting. Each was added alone to an issue-triage agent that already had prompt caching and input trimming (image resizing and tool search) on.

The long variant of that job cost $1.09 USD a run with no lever. The prune, which rewrites oversized search results, cost 39% less. Compaction, triggered at 80,000 input tokens, cost 32% less. Context editing, which clears tokens from the prompt while keeping the three most recent tool uses, cost 4% more, and the comparison counts a change under 10% as no change. For a long, already cached run like this one, the prune and compaction are the levers to try first.